Vercel was internally building whole agents out of skills, its Chief of Software Andrew Qu told Anthropic, though he said it still felt new. Much of the company's work was skill-based, producing agents that are more markdown- and resource-heavy. On adoption beyond Vercel, Qu offered an assessment and a prediction: "I don't think it's a big industry-wide thing yet, but I think it will be."